**Q: New admin here. Claude Tag tells me setup is incomplete for a channel. How do I finish it?**

The notice you're seeing in Claude Tag admin settings is "These settings aren't applied while Claude Tag setup is incomplete for this workspace or channel." Next to it is a button labeled **Resume** *workspace* **setup**, with the Slack workspace's name in the middle. Select it and complete the remaining setup for that workspace.

Since you're on a channel's page, the name in the button is the workspace that the channel belongs to, not the channel's own name. The setup to finish is the workspace's. Anything you already configured on the page is kept while the notice is showing.